Crawlability and site health are read from the number of pages in the search index, a metric named pages indexed. How well titles and meta descriptions work is read from clicks over impressions in search results, named organic CTR. Time to interactive is tracked as page load speed, a third-party authority score as domain authority, and organic conversions over organic sessions as organic conversion rate. Along with organic sessions, keyword rankings, backlinks and top entry pages, these form the SEO table of the performance-report skill in Anthropic's knowledge-work-plugins marketing plugin.